# `claude plugin validate` and testing in Claude Desktop on 3P

`claude plugin validate` is the terminal command to run after adding a remote MCP server to a plugin's `.mcp.json`. Point it at the plugin's own folder:

```bash
claude plugin validate <plugin-folder>
```

The command isn't the whole check. Claude Desktop on 3P runs its own version of Claude Code, and that version can skip an entry that the terminal's version accepts, so the server also needs a test inside the app. A skipped server is still listed as a connector even though Claude can't use it.